Adaptive thinking means that a Claude API conversation can be uneven: some turns include thinking, the work Claude does before it answers, and other turns have none. Claude settles the question separately for each request, so application code should not assume that thinking accompanies every turn. One model is more regular at upper effort levels: Claude Fable 5.2 thinks before almost every reply at `high` effort and higher.